The baseline of a Claude Tag session in Slack is what Claude can do even with nothing connected, and every session starts from it. Claude reads its own thread and the channel's history, including pinned items. It searches the workspace's content. It also writes and runs code inside the sandbox, the session's working environment, which lets it produce a chart from a posted CSV or a doc from a long thread.